The bug tracker at Amara's mobile-game studio holds dozens of small, well-described tickets that nobody gets to. She wants something that picks one up, fixes it and keeps going when the tests fail.

Anthropic's launch-your-agent skill lists this in its examples bank for Claude Managed Agents as "Engineering agent: issue → PR", drawn from the CMA_orchestrate_issue_to_pr and fix_failing_tests cookbooks. Its v0, the version to build first, takes an issue, fixes it, opens the pull request, and recovers when CI or review pushes back.

The bank names three next directions. One is GitHub MCP plus a vault, the Managed Agents store for credentials. Another is triggering the agent from her tracker. The third is a grounding pass on an unfamiliar repo first, following the explore_unfamiliar_codebase tutorial.